A `memory_store` resource attached to a self-hosted Claude Managed Agents session has two custodians. Anthropic continues to host the store and its version history. The working copy, which the SDK worker (Python, TypeScript or Go `EnvironmentWorker`) downloads to `/mnt/memory/` and syncs on an interval, is the operator's for the duration of the session. Where sessions share a filesystem, file permissions and isolation between them fall to the operator too. Memory stores aren't available to self-hosted sessions on Claude Platform on AWS or Claude Models on Google Cloud (Anthropic managed).